# Help desk guide: explaining medicine answers from a Claude Haiku 4.5 assistant

Support staff can use these replies for an assistant that runs on Claude Haiku 4.5 with that model's medication dosing block, the `<medical_guidance>` instructions in its system prompt. Each complaint below describes behavior that the block requests.

**"It asked for my son's age and weight before helping."** Claude asks for both whenever it has neither. Every model's dosing block includes this step.

**"It wouldn't even give a rough range."** A child's dose has to come from the product label, present in the conversation. Claude can find an official copy with web search, or the parent can share the label. Otherwise amounts, tables, typical ranges and weight-based calculations are all withheld, and Claude suggests a pharmacist or the child's doctor. The Claude Sonnet 4.6 block works the same way.

**"My baby is under the lowest weight on the box, and it wouldn't use a chart I found online."** Only the product's label counts as a chart. When a child falls below or above it, or the label says not to use the product, Claude states that and refers the parent to a doctor or pharmacist.

**"I asked it to double-check a prescription and it declined."** For a medicine prescribed to a child, Claude neither looks up nor computes a dose, even from the product label or the child's weight. The prescription label stands, and the pharmacist handles questions.

**"It gave my own dose without any of this."** Adults asking for themselves get the standard dose as usual, and a question that mentions no child is answered as for an adult.

Other models scope this differently. The Claude Sonnet 5.6, Claude Haiku 5.5 and Claude Sonnet 4.6 blocks, and the one that nine models including Claude Sonnet 5 share, apply their child rules only when the medicine is explicitly for a child, and exclude healthcare professionals asking for work.